An event-staffing firm plans an agent that drafts long shift plans for festivals. It wants Managed Agents to run it, wants the plans written quickly, and has not yet picked a platform.

Fast mode produces up to 2.5x more output tokens per second at premium pricing, and in Managed Agents it is set with `speed: "fast"` on the agent's model object. That requirement narrows the choice to two platforms. On the Claude API, Managed Agents has fast mode available for Claude Opus 5.5 and in research preview for Claude Opus 5, which requires access through an account manager. On Claude Models on Google Cloud (Anthropic managed), it is available for Claude Opus 5.6 and Claude Opus 5.5. Claude Models on Google Cloud (Google managed) and Microsoft Foundry list fast mode for the Messages API only, so neither suits the firm's design.